# Worked example: from raw data to a finished figure in Claude Science

Nadia, a biologist on the Max plan, has raw gene expression data and a paper to write. She wants to use Claude Science, the beta set of research tools in Claude.

**Turning it on.** Max, like Pro and Ultra, lets the user do this directly. Nadia visits claude.ai/science, selects **Turn on Claude Science** and completes the setup steps. From then on she can use it in chat on the web, desktop and mobile.

**Choosing a project.** Nadia uses the new version of projects, which is in beta. She picks a project that is private to her, because in the new version Claude Science doesn't work in shared projects yet.

**Running the analysis.** She points Claude at the raw data and states her question. Nadia steers, while Claude cleans the data, writes and runs the code, and makes the figures.

**Exploring and polishing.** An interactive viewer lets her explore gene expression, and viewers also cover cell types and proteins. When one part of a figure needs a change before publication, she clicks that part and tells Claude what to alter.

**Verifying a result.** Before she relies on a number, Nadia looks at the code that produced it. She also downloads the analysis as a Jupyter notebook to explore it in her own tools.

**Bringing in colleagues.** Working with a team in Claude Science means sharing an analysis or writing up results together, so Nadia shares the analysis with her co-authors.